**Q: For a code generation prompt I'm checking format, valid syntax and task following. I figured one type of grader has to handle all three. Which should I pick?**

You can split the criteria between two grader types, which is how Claude Academy's Claude with Amazon Bedrock course groups them. Format (returning only Python, JSON or regex without explanation) and valid syntax work well with code graders, which evaluate output programmatically using custom logic. Task following, meaning that the response directly addresses the user's task with accurate code, is better suited to a model grader, where another AI model assesses the output. The reason for that assignment is the model grader's flexibility. So use code for the first two criteria and a model for the third.